**We run self-hosted GitLab, and another team is on Bitbucket. I assumed Claude Code marketplaces were GitHub-only, so are we stuck mirroring everything?**

No mirroring is needed. Claude Code's `extraKnownMarketplaces` setting, which registers plugin marketplaces by name, supports a `git` source type that works with any git hosting service, including self-hosted GitLab and Bitbucket. Set the inner `source` to `git` and give the repository's `url`:

```json
{
  "extraKnownMarketplaces": {
    "security-plugins": {
      "source": {
        "source": "git",
        "url": "https://git.example.com/security/plugins.git"
      }
    }
  }
}
```

The separate `github` type, which takes a `repo` field instead of `url`, is the one for GitHub repositories. Both of your teams can use `git` with their own URLs.